**Serving the commerce-agents merchant tools on a non-loopback host**

A developer who configures merchant-mcp-server, from the anthropics/commerce-agents repository, with a host other than loopback will see it refused. The rule comes from `commerce_common.mcp_server`, and it has one exception: the developer declares that an authenticating gateway of their own sits in front of the server. That declaration is made through the environment, by setting `MERCHANT_MCP_UNSAFE_ALLOW_NO_AUTH=1`.